**Delete chat and cloud sessions in the unified Claude experience**

Delete chat, a Compliance API endpoint for Claude Enterprise organizations, reaches beyond messages when the chat is in the unified Claude experience, where a chat can continue in a session in the cloud. It also deletes the cloud sessions that were started for that chat. The reach stops there: sessions that those sessions started are not deleted.